"It seemed smarter when I asked it a few questions" is the only evidence a developer has for moving a wine-list writer for restaurants to a new Claude model. The restaurants use the current agent daily, so an experiment shouldn't touch it.

With Claude Managed Agents (beta), the evaluation runs on a copy of the agent. Give the copy everything that the real update would contain:

- the new model;
- the draft prompt changes, covering the system prompt, the skills and the messages you send, written with the new model's prompting guide;
- the chosen model settings, such as `effort`, `speed` and `inference_geo`;
- the chosen advisor, which is a second model that the agent consults, if it has one.

Run typical tasks, such as last month's real menus, on both the original and the copy. Compare results, cost and latency before updating the original agent.